**The wrong secret went into setup: is it still live?**

Yes. Storing an API key or token by accident as a Claude Enterprise MCP tunnel's setup token doesn't invalidate it. Before having it revoked, find out where else it's used, since those uses stop with revocation. Look on the other tunnel's page for a setup token that was issued for a different tunnel. This guidance covers research preview tunnels from release 3.0.0 on. One credential is exempt from revoking: for a connect token that an install is using, follow the "replace the connect token" procedure.